A freelance web developer, Noor, set one environment variable hoping that codebase searches and planning would move to Haiku. Her own helpers without a `model` field switched over, but the searching and planning ones didn't.

Those two are Explore and Plan, subagents built into Claude Code. Setting `CLAUDE_CODE_SUBAGENT_MODEL` alone leaves their model unchanged. To move them as well, Noor needs a second variable, `CLAUDE_CODE_SUBAGENT_MODEL_FORCE`, set to `1`, which requires Claude Code v2.1.257 or later. Both go in the `env` block of a settings file:

```json
{
  "env": {
    "CLAUDE_CODE_SUBAGENT_MODEL": "haiku",
    "CLAUDE_CODE_SUBAGENT_MODEL_FORCE": "1"
  }
}
```

The reach is wider than Explore and Plan. With forcing on, Claude Code also ignores the `model` field in the subagent definitions she wrote.